**Decision guide: missing or thin documents in the litigation-legal `/chronology` skill**

The `/chronology` skill in Anthropic's litigation-legal plugin (GitHub repository anthropics/claude-for-legal) builds a timeline from matter documents. It gives Claude specific instructions for the cases where those documents fall short.

**Is a declared document source inaccessible?** Claude is to name it explicitly in the Gaps section of the output. Carrying on silently is ruled out.

**Is coverage of a period thin?** Signs include fewer documents than expected for a claimed time window, a custodian whose mailbox isn't accessible, or a production that hasn't landed. The "no silent supplement" rule applies: Claude reports what was found and stops, and it does not fill the gap from web search, public record search or model knowledge without asking. The user then chooses among four options:

1. Point to additional sources, such as a Bates range, folder or mailbox.
2. Try a different MCP connector (an integration configured in the user's environment), if one is configured.
3. Search the web for public-record events in the window. Results are tagged `[web search — verify]` and should be checked against a primary source before anyone relies on them.
4. Stop and note the gap.

The skill's reason for asking is that "A lawyer decides whether to accept lower-confidence sources; the skill does not decide for them."

**Can an event be traced to a retrieved document?** If so, the Sources column records its file path, Bates number, MCP connector or declared document-storage source. If not, the entry carries an inline tag: `[web search — verify]`, `[model knowledge — verify]`, or `[user provided]` when the user stated the fact during the session.